**My test asserts one progress note per tool call and keeps flaking. Is the count not guaranteed?**

*This is Claude Mythos 5.1. I also wondered whether interleaved thinking suppresses the notes.*

Loosen the assertion to "zero or one." Progress updates (beta) are the short notes that supported models, Claude Mythos 5.1 included, write as `thinking` blocks between tool calls. A tool call has at most 1 update in front of it, and the model is free to skip any of them, so five tool calls can come with fewer than five updates.

Interleaved thinking isn't required, and it doesn't block updates. They appear whether or not it is in use, and a single Claude API response can contain both.